**`client.messages.parse()` with a raw schema in TypeScript**

In Anthropic's TypeScript SDK, `client.messages.parse()` handles structured outputs (Claude replies that follow a JSON schema) from a plain schema when `output_config.format` is built with `jsonSchemaOutputFormat`. Declaring the schema inline with `as const` gives `response.parsed_output` the schema's object type or `null`; an imported or generated schema leaves it typed as `unknown`.

```typescript
import { jsonSchemaOutputFormat } from "@anthropic-ai/sdk/helpers/json-schema";

const client = new Anthropic();

const response = await client.messages.parse({
  model: "claude-opus-5-6",
  max_tokens: 1024,
  messages: [{ role: "user", content: "Extract: Room B is available." }],
  output_config: {
    format: jsonSchemaOutputFormat({
      type: "object",
      properties: { room: { type: "string" }, available: { type: "boolean" } },
      required: ["room", "available"],
      additionalProperties: false
    } as const)
  }
});

// { room: string; available: boolean } | null
console.log(response.parsed_output);
```